An antiques-auction assistant rewrites its standing instructions on every turn to include the current high bid, and it sends Claude's earlier reasoning back with each request. The developer had accepted paying for lost reuse, but some requests now fail with a 400 error.

On Claude models with preserved thinking, edits risk more than a prompt cache miss. If the tools, the system prompt or an earlier message were edited, a Claude API request that sends thinking blocks (Claude's earlier reasoning) back can get a 400 error.

The fix is to leave the tools, the top-level system prompt and earlier messages as first sent, and to append changes. On a model that supports mid-conversation system messages, which excludes Claude Sonnet 5, the update goes in as the text of a new message, and the cached prefix still matches:

```json
{"role": "system", "content": "The current high bid on lot 14 is $320."}
```